**Q: A coworker told me n8n's AI chat can help fix broken workflows, not just create new ones. Was she right?**

She was. n8n's AI Workflow Builder, which is powered by Claude, is both a workflow creator and a debugger, and the same chat interface handles both jobs. When a workflow breaks, a user can describe the problem and get help fixing it. The Claude customer case study on n8n presents this as an alternative to relying purely on documentation or community forums.